# Worked example: from claim chart to recommendation in `fto-triage`

Suppose a user of the ip-legal plugin from Anthropic's claude-for-legal repository runs the freedom-to-operate (FTO) triage skill:

```
/ip-legal:fto-triage "an on-device speech recognition model for consumer wearables, US launch first"
```

Assume that two patents are selected for charting, each with one independent claim. The skill's memo template has Claude quote the exact text of each claim, fill in a table and then state a literal read:

```markdown
| Element | Practiced by the product? | Basis |
|---|---|---|
| [element 1] | [yes/no/possibly] | [mapping or gap] |
| [element 2] | [yes/no/possibly] | [mapping or gap] |
```

**First patent: every element is "yes".** The literal read is that all elements map. The skill's recommendation is to stop and get patent counsel. Typical paths are a formal FTO opinion, designing around the claim, taking a license, challenging validity by inter partes or post-grant review (IPR/PGR) or, rarely, proceeding at risk. Choosing is a business decision informed by counsel.

**Second patent: one element depends on how a term is read.** Claim construction is dispositive, so the recommendation is a full FTO study by registered patent counsel and no launch on the triage.

Each chart mentions two further theories as flags only. A plausible read under the doctrine of equivalents (insubstantial differences from a claimed element) requires attorney construction. Induced, contributory or divided infringement theories require attorney analysis.

The memo's first-line recommendation is the full FTO study, unless the search found nothing and a comprehensive search already ran. The matter is routed to the patent outside counsel named in the practice profile.